The `performance-review` skill, which Anthropic includes in the human-resources plugin of its anthropics/knowledge-work-plugins repository, tells reviewers to focus on behaviors rather than personality. It illustrates the tip with a pair of sentences: "Your documentation has been incomplete" describes a behavior and is the recommended style, while "You're careless." comments on personality and is the style to avoid.